After several hours with no activity, Claude Code (v2.1.228 or later) can end a comment watch that it began by itself on an artifact, the page your session published to claude.ai. The remedy is a republish: ask Claude to publish the artifact again and watching restarts. That fix applies to three endings, marked `(idle)`, `(connection lost)`, and `(made room for a newer watch)`. Look for one of those markers after the message `Stopped watching Artifact: <name>`.